While writing test cases, QA analyst Mei notices two similar-looking identifiers in one response and cannot tell whether they are duplicates or which one names what.

They are separate values. In the Claude Compliance API, the `ArtifactRetrieveResponse` object, which carries the metadata of an artifact version, has two string identifiers. The field `id` is the artifact ID, and `version_id` is the artifact version ID. Their example forms differ in the prefix:

```
id: 'claude_artifact_abc123'
version_id: 'claude_artifact_version_abc123'
```

The distinction affects how Mei builds requests. Both Artifacts endpoints, `GET /v1/compliance/apps/artifacts/{artifact_version_id}` and its `/content` sibling, take an artifact version ID in the path, so the value that fits there is the kind found in `version_id`. Her tests should check the two fields independently.